**I'm seeing error 1003 from the Zoom Video SDK on Windows. A colleague said anything in the low 1000s is an authentication problem. Is he right?**

He is right about the grouping. The Windows API reference in the partner-built Zoom plugin (anthropics/knowledge-work-plugins) places authentication errors of the `ZoomVideoSDKErrors` enum in the 1000+ range and lists five of them, 1001 through 1005. Your code, 1003, is `ZoomVideoSDKErrors_Auth_Wrong_Key_or_Secret`. Its neighbor 1002 is the empty key or secret case.

```cpp
// Auth errors (1000+)
ZoomVideoSDKErrors_Auth_Error = 1001,
ZoomVideoSDKErrors_Auth_Empty_Key_or_Secret = 1002,
ZoomVideoSDKErrors_Auth_Wrong_Key_or_Secret = 1003,
ZoomVideoSDKErrors_Auth_DoesNot_Support_SDK = 1004,
ZoomVideoSDKErrors_Auth_Disable_SDK = 1005,
```